Whether you prefer clicking through a console or scripting against an API, Workload Identity Federation for the Claude API supports your approach. For programmatic management of service accounts, federation issuers and federation rules, use the Admin API; each resource type has its own reference for parameters and response schemas. For a guided path that builds all three resources and then checks the connection from end to end, visit `platform.claude.com/keys/workload-identity` in the Claude Console and select **Connect workload**.